**Are any use cases or data types simply off-limits for the official MCP Registry?**

The Terms of Service include two such limits among the prohibitions for Model Context Protocol (MCP) developers. First, you may not use the official MCP Registry for any activity in which its use, or its failure, could lead to death, personal injury or environmental damage.

Second, you may not use the Registry to process or store data that is subject to the International Traffic in Arms Regulations, which the U.S. Department of State maintains. You agree to both restrictions by accessing and using the Registry, including when you submit MCP servers or data about them.